**Q: We want transcripts from Zoom meetings while they're still happening. Scribe does transcription, so that's the one to use, right?**

Not for that case. The Scribe runbook in the partner-built Zoom plugin for Claude (anthropics/knowledge-work-plugins) begins by checking that you have the right product, and it sends a live meeting media stream or botless live transcription to `rtms` instead of `scribe`. The runbook keeps you on `scribe` when the transcription is file-based or storage-based. A third route applies when a meeting bot joins the meeting and records it before anything is transcribed: in that design, the runbook says to chain Meeting SDK Linux first.